`policy-drafting`, a skill in the employment-legal plugin of Anthropic's anthropics/claude-for-legal repository, names pay transparency, non-competes and final pay as topics where jurisdictions commonly differ. According to the skill, a growing list of states requires pay ranges in job postings. It says non-competes are unenforceable in some states and points to the hiring-review skill on that subject. For final pay, it notes that timing varies widely.